# How to give Claude Tag channels a GitHub Enterprise Server repository

These steps are for admins whose code lives on a GitHub Enterprise Server (GHES) instance with a public internet address. Claude Tag controls repository access in channels through bundles. A repository granted in a bundle is available to Claude in every channel where that bundle applies.

1. **Create a GitHub App on your own instance.** Anthropic's Claude GitHub App isn't installed on GHES. You create an app on your server in its place. Claude Code shares this setup, so follow the Claude Code GitHub Enterprise Server guide to create the app and register it.
2. **Finish registering the host.** Registration of a GitHub Enterprise host with your Claude organization isn't fully self-serve. If you can't complete it with the guide alone, bring it to your account team.
3. **Open the dialog for adding a repository to a bundle.** With the host registered, this dialog includes a **GitHub instance** picker.
4. **Select your host in the picker** and grant the repositories that the team needs.
5. **Add the bundle to the workspaces and channels** where people will request code work.

The bundle grant decides what Claude can use in a channel, exactly as it does for github.com repositories. A teammate who has connected a personal GitHub Enterprise account on claude.ai gains no extra reach there, because personal connections don't apply in channels.

A grant makes a repository available without cloning it. Ask the team to name the repository in the first message of a code task so that Claude clones it into the session.